**So if design-space-explore finds external references, it just sets a flag in the output and carries on?**

No, a logged flag alone is not enough. In Anthropic's Claude for Manufacturing plugin, the design-space-explore skill does record `external_references_present` when a CAD model references geometry in another document, but it also tells Claude to warn the engineer before generating anything. The warning has to name what is referenced and say that variant generation can break it. The purpose is to let the engineer decide whether to proceed with that risk understood, instead of discovering a broken assembly reference after the batch of variants has already run.